**One required field left, or none: building beta objects in Java SDK v3**

When a class stops asking for its single-valued `type` in Claude Java SDK v3, which targets API version `2026-10-21`, what remains decides how you create it. If exactly one required field remains, a factory method accepts it directly, as in `BetaManagedAgentsTextBlock.of("Hello Claude!")`. The builder form `BetaManagedAgentsTextBlock.builder().text("Hello Claude!").build()` also works once `.type(...)` is deleted. If nothing required remains, the old `of(type)` factory is removed and an empty builder does the job: `BetaManagedAgentsAlwaysAllowPolicy.builder().build()`.